A game studio uses several agents to generate quest dialogue, check lore and balance rewards. A tools programmer wants a small terminal command that prints one line per agent, showing who is working and who has stopped.

In Claude Managed Agents (beta), each agent in a multiagent session has its own session thread, and the Python SDK lists them with `client.beta.sessions.threads.list`. Each thread exposes `agent` and `status`:

```python
for thread in client.beta.sessions.threads.list(session.id):
    agent = thread.agent
    label = agent.type if agent.type == "advisor" else agent.name
    print(f"[{label}] {thread.status}")
```

The label line handles two cases. When `agent.type` equals `"advisor"`, the type serves as the label, and for every other thread the label is `agent.name`. The output includes a line for the primary thread as well, because the full list contains it alongside the child threads.